A train-timetable puzzle app lets its operator choose among several Claude models, old and new, and the developer hopes a single request shape can ask all of them to reason before answering. The Claude API feature is extended thinking, and it has two shapes, chosen by model.

Fable / Mythos 5/5.1/5.2, Opus 4.6+ and Sonnet 4.6+ take adaptive thinking. Older models take an explicit token budget, which must be 1024 or more and must stay below `max_tokens`. The TypeScript code therefore branches on the model:

```typescript
// Fable / Mythos 5/5.1/5.2, Opus 4.6+, Sonnet 4.6+
thinking: { type: "adaptive" }

// older models, with max_tokens: 16000
thinking: { type: "enabled", budget_tokens: 4000 }
```

Using the budget form everywhere would break: it is deprecated on Opus 4.6 and Sonnet 4.6, and Fable / Mythos 5/5.1/5.2, Opus 4.7+ and Sonnet 5+ reject it with a 400.